# Troubleshooting nested skills served over MCP

These entries concern Agent Skills delivered through the MCP Skills Extension, SEP-2640 (created 2026-04-23, status Final; the current MCP specification is authoritative for subsequent changes). A nested skill is a skill whose `SKILL.md` lives in a descendant directory of another skill, which the extension permits.

**"I approved the outer skill, and the host asks again for the inner one."**
This is the required behavior. Approval applies to a single skill and says nothing about the skills nested within it. Activation means loading the nested skill as a skill in its own right, either through the host's skill-loading machinery or by giving effect to its frontmatter. It takes fresh, explicit user consent, which the outer approval cannot replace.

**"I activated the nested skill, and its `allowed-tools` still needs approval."**
Activation turns it into an ordinary skill. Its frontmatter then takes effect under the rules for every MCP-served skill, and those rules include the approval gate on `allowed-tools`.

**"`skills/list` shows no parent-child relationship."**
Publication is flat, and nothing in the listing marks nesting. A nested skill's entry looks like any other. Its `uri` happens to share a path prefix with the enclosing skill's `uri`.

**"The nested skill has no entry, although its parent does."**
A nested skill is published as any skill is: through its own `skills/list` entry or by explicit reference. Add an entry for it, or point to its URI explicitly.

**"Which part of the nested URI is the name?"**
The nested skill's directory name is its `name`, and the enclosing skill's path joins its organizational prefix. In `skill://git-workflow/hotfix/SKILL.md`, the name is `hotfix` and the prefix is `git-workflow`.